**Glossary: storage and encryption terms in Claude Admin API sensitive actions**

Paths below follow `https://api.anthropic.com/v1/organizations` unless written from `/v1`.

**Sensitive action.** An Admin API request in a Claude Console organization that by default is sent with an access token. There are three groups: people and access, storage and encryption, and security and monitoring. They concern, in order, who has access, where data is stored or how it's protected, and how the organization is protected or monitored.

**`org:admin`.** The scope that the access token needs for every sensitive action but one.

**External key requests.** `POST /external_keys` creates an external key and `POST /external_keys/{external_key_id}` changes one.

**External Storage requests.** `POST /external_storage` creates it, `POST /external_storage/{external_storage_id}` changes it, and `POST /external_storage/{external_storage_id}/activate` activates it.

**`external_key_id`.** The field that sets a workspace's external key. Including it makes `POST /workspaces` or `POST /workspaces/{workspace_id}` a sensitive action.

**`inference_data_privacy`.** The field that sets a workspace's External Storage or human review. It has the same effect on those two workspace requests.

**Archive.** `POST /workspaces/{workspace_id}/archive` counts as a sensitive action when External Storage is attached to the workspace.

**`data_controls` (project).** `POST /providers/google/projects/{project_number}/data_controls` sets the encryption keys or buckets for Claude Models on Google Cloud (Google managed), with an `org:admin` token.

**`data_controls` (user profile).** `POST /v1/user_profiles/{user_profile_id}/providers/google/data_controls` sets the same things for one user profile. It's the only sensitive action outside `/v1/organizations`, and its token needs `user:developer` or `workspace:developer` instead of `org:admin`.